**Q: How does Carta Healthcare keep Claude from grabbing a lab value or weight from after the surgery?**

Carta Healthcare's system incorporates patient-specific context at runtime, so Claude has a precise time boundary for each question. Anthropic's April 8, 2026 article on the company's Lighthouse platform, which extracts clinical registry data from patient records, gives two cases. The prompt for pre-procedure glucose specifies the procedure start time and asks for the most recent glucose before that moment. For pre-procedure weight, the requirement is a weight documented before a specific procedure start time. The most recent weight in the record may have been taken two days after the operation, and that value is inadmissible.